**Q: Beyond controlling the mouse and browser, what else comes with the computer-use-best-practices quickstart? I'm curious about running code and debugging.**

For running code, the computer-use-best-practices quickstart in anthropics/claude-quickstarts includes `bash` and `python` tools. Both are sandboxed through `sandbox-exec`, a Mac-specific mechanism, and the sandbox profile is in the `sandbox/` directory. For reviewing what happened, the demo records trajectories, which are records of agent runs, under `runs/…` and includes a Streamlit viewer for them. You open the viewer with:

```bash
python -m streamlit run dev_ui/trajectory_viewer/app.py
```

For debugging, there is a FastAPI debug panel that lets you exercise the tools by hand.